A developer named Anil supports field technicians who search thousands of pages of equipment manuals. His prototype on AWS pastes whole manuals into each request to Claude, and he would prefer to find the relevant passages first and send only those.

That pattern is Retrieval Augmented Generation (RAG), and the Claude Academy course "Claude with Amazon Bedrock" has a 10-lesson module by that name. It is an implementation guide for production RAG systems, which suits someone moving beyond a prototype. The "Retrieval Augmented Generation" module covers:

- text chunking
- embeddings
- hybrid search with BM25
- multi-index architectures
- reranking
- contextual retrieval

Anil should bring Python proficiency, basic knowledge of handling JSON data, and an AWS account with Bedrock access.